**Q: We have Infor M3 connected, so I assume Claude for Manufacturing onboarding won't need our part master or routings. Correct?**

Not entirely. With Infor M3 live, the `onboarding` skill of the Claude for Manufacturing plugin skips only the part master. M3 gives this plugin no routings, so the routing export is still requested during document intake. The whole part master / routing export line is skipped only when NetSuite is live. A similar rule covers maintenance history: it is skipped when a connector to your CMMS, the maintenance system, is live, a status the skill writes as `live (custom)`.